A Claude Code plugin that keeps some skills outside its default `skills/` folder can load both sets: list the extra directories under the `skills` key in the manifest, `plugin.json`, and the default folder is still scanned. An entry may be a folder with `SKILL.md` directly inside or a parent directory of `<name>/SKILL.md` folders. To scan the plugin root itself, use the value `"."`. One path or an array of paths is accepted.